# Review: a Claude Code permission setup that overestimates its rules

A teammate proposes these rules for Claude Code sessions in Manual mode, the mode that asks before edits and commands:

```text
Allow rule:           Bash(git *)
In permissions.deny:  curl and wget commands
Sandboxing:           off
```

Their description says: "No more git prompts, no network access from Bash, and Claude can't write outside the repo."

**On the allow rule.** Allowlisting frequently used safe commands is the supported remedy for prompt fatigue, and it can be done per user, per codebase or per organization. It won't remove every prompt, though. When Claude Code can't fully analyze a Bash command, Manual mode asks first even if `Bash(git *)` covers part of it, and commands that match nothing need approval by default. Sandboxed commands in auto-allow mode can skip the prompt for unanalyzable commands.

**On the deny entries.** They stop Claude from running those commands, which otherwise prompt by default in Manual mode. A deny rule matches the command as written, so it can't support the claim of no network access. Sandbox network isolation is the control that doesn't depend on command text.

**On writes outside the repo.** The working directory boundary makes Claude Code ask before its file tools read or write outside the starting folder and its subfolders, apart from some of its own files such as auto memory files. It is a permission prompt, so an approved Bash command can write anywhere your user account can.

**Requested change.** Turn on the sandboxed Bash tool with `/sandbox`. It gives Bash commands filesystem and network isolation and restricts them at the operating system level. Reviewing proposed code and commands before approval remains each user's responsibility.